**Q: Once diligence findings are in, can Claude turn them into the material contracts schedule for the purchase agreement? And is there something for getting it set up on how our firm works?**

The Corporate Legal plugin for Claude Cowork has a skill for each. `/material-contract-schedule` takes your diligence findings and builds the material contracts disclosure schedule. It applies the purchase agreement's own definition of Material Contract and formats the result to match the agreement's schedule format.

For setup, `/cold-start-interview` runs a house cold-start interview covering your request list and a prior memo. It also includes a per-deal pass that gathers context specific to the transaction at hand.